# Design note: sorting Claude Enterprise features by BAA status

When planning which Claude Enterprise features to offer in an organization that has enabled HIPAA, it helps to group them by how Anthropic's Business Associate Agreement (BAA) treats them. "Eligible Service" is the BAA's label for a covered feature, and in the first two groups below the label applies under versions of the BAA accepted after December 2, 2025.

**Covered.** Chat, Voice, Web Search and Research are Eligible Services.

**Covered with a carve-out.** File creation and code execution is an Eligible Service, but network access and use of external websites are excluded. The exclusion is attached to this feature, so the covered status of Web Search should not be read as extending to network access from file creation and code execution.

**Usable, with third-party transfers uncovered.** MCPs / Connectors and Enterprise Search, also called "Ask Your Org", can be used. What the BAA leaves out is the sending of data to third parties through them.

**Usable, but not covered.** Skills differ from the previous group because the feature itself is outside the BAA, with no narrowing to third-party transfers. Organizations that have enabled HIPAA get Skills off by default, and an Owner who wants them goes to Organization settings > Plugins & skills and opens the "Policy" tab.

The last two groups share a consequence for whoever enables them. Administrators who turn on MCPs / Connectors, Enterprise Search or Skills are responsible for ensuring that their workforce uses those features in compliance with applicable legal obligations. A rollout plan should treat each of these as a separate administrative decision.